The value `"excluded"` for `response_inclusion` makes the Claude API drop certain blocks from its response: the nested `server_tool_use` and result block pairs that a completed code execution call in the same response consumed. It needs web search tool version `web_search_20260318` or later and suits agentic workflows with no use for raw search content. Token usage stays the same, since Claude reads the code's output instead of those blocks.

```json
{
  "tools": [
    {
      "type": "web_search_20260318",
      "name": "web_search",
      "response_inclusion": "excluded"
    }
  ]
}
```